An operations analyst started long file-sorting tasks in Claude Desktop before lunch and often came back to find Claude waiting for permission at the third step. She asked her IT administrator whether a task could run through without the questions.

For third-party (3P) deployments, Claude Desktop v20.3155.1 (2026-12-24) added `skipApprovalsEnabled`, which is off by default. If the administrator sets it to `true`, people can pick "Skip all approvals" for tasks. Claude then uses tools, edits files, and fetches web pages without asking. This can put organizational data at risk, which the administrator has to weigh before turning it on. His tool rules still hold: tools that he blocked stay blocked, and tools that he set to `ask` still prompt. The analyst's task can therefore still stop at one of those tools.